Some employees get access to weight management support through the benefits plan their employer sponsors. One such offering pairs participants with human coaches, gives them a structured curriculum to follow and adds accountability tools, taking a behavior-based approach to weight. The company behind it is Wondr Health, a North American digital health startup and the subject of an Anthropic customer case study about building on Claude.